**Which `tool_choice` types does `claude-opus-5-6` accept? My pipeline depends on one tool always being called.**

Two types are accepted: `auto`, which is the default, and `none`. A request with another type can return a 400 error, so forcing a tool call isn't possible on Claude Opus 5.6. The field is spelled `toolChoice` in the Java and PHP SDKs and `ToolChoice` in C# and Go, which is useful when you search a codebase for leftover settings.

For your pipeline, move the instruction into the prompt. Leave tool choice at `auto` or omit it, and ask for the call in words, naming the tool you want used. Code coming from Claude Opus 5 or earlier Opus models, or from Claude Sonnet 5, needs this change if it forced calls.